**`workspace_id` on `anthropic_federation_rule`**

`workspace_id` is the argument of `anthropic_federation_rule`, in the public beta Anthropic Terraform provider, that gives the ID of the workspace to enable the federation rule in. It is required unless `applies_to_all_workspaces` is `true`. Changing the value disables the rule in the old workspace. Removing the argument leaves the rule's workspaces as they are. To add workspaces, use the `anthropic_federation_rule_workspace` resource. The ID below is a placeholder.

```terraform
workspace_id = "wrkspc_01AbCdEfGhJkLmNpQrStUvWx"
```